Sofia, an analyst at a company on a Claude Enterprise plan, picked Opus as her usual model and wonders whether that preference lives only in a file on her laptop.

In Claude Code, saving a default with `/model` writes the `model` field in user settings. On an Enterprise plan, when she is logged in with her claude.ai account, Claude Code also records the choice on that account. This requires Claude Code v2.1.280 or later. She saves a default by pressing `Enter` on a row in the picker or by typing the name:

```text
/model opus
```

Two selections leave the recorded choice unchanged: the Default option, and `opusplan`, the mode that uses `opus` during plan mode and `sonnet` for execution. If Sofia later picks either of them in `/model`, her account still holds Opus as the recorded choice.